`subagents.inline_agents` controls whether a Claude Managed Agents (beta) coordinator of type `multiagent_20261001` can delegate to subagents it defines itself. Setting it to `{"type": "disabled"}` stops that while preserving the roster, the developer's list of agents the coordinator may call.

```json
"inline_agents": {"type": "disabled"}
```

That line goes inside `subagents`. The broader `subagents: {"type": "disabled"}` goes further and turns the roster off as well. When dynamic workflows are on, the same disabling is also needed under `workflows`.